Customers of an appliance help desk upload manuals and ask for the gist. The developer worries that giving `claude-haiku-5-5` a complete PDF toolkit, form-filling guide included, will load pages of irrelevant text every time.

An Agent Skill avoids this, because Claude reads its files on demand. Take a custom Skill named `pdf-processing`, which is separate from the pre-built `pdf` Skill. It holds main instructions in `SKILL.md` and a form-filling guide in `FORMS.md`. A customer writes, "Extract the text from this PDF and summarize it." `claude-haiku-5-5` triggers the Skill by reading it with bash:

```bash
cat pdf-processing/SKILL.md
```

The instructions are now in context. Since the request involves no form filling, the model leaves `FORMS.md` unread and completes the summary from `SKILL.md`. On the Claude API, this setup requires the code execution tool.